An on-call engineer at a payments startup is asked how long the next stopgap will keep an overloaded internal tool alive. Nobody can give her an exact answer, but Anthropic's experience supplies a sobering sequence. Sachin Malhotra's September 2026 article describes three quick fixes to Anthropic's test impact analysis service, which picks the tests that run on each code change. The first fix was a bigger machine, and it lasted 70 days. The second was sharding, which split the service's state by package across separate workers, and it lasted 29 days. The third was daily restarts, which bought less than a day. These patches came while CI job volume was growing 25x over six months, and Anthropic ended up redesigning the service's architecture.